**Fiverr's MCP: hiring freelancers from a conversation with Claude**

Fiverr has a listing in the Claude marketplace on claude.com, at `/marketplace/plugins/fiverr-mcp`. The listing carries the tagline "Find and hire freelancers" and an "Add to Claude" link. It calls the product Fiverr's MCP and describes its purpose as helping a user find and hire freelancers for any project directly from the conversation.

The listing describes two ways to reach a freelancer. In the first, the user does the searching and judging. Talents, the listing's word for the freelancers on offer, can be searched by skill or by project type. Before committing to anyone, the user can check a candidate's ratings, read reviews, and browse the candidate's gigs and pricing.

The second way is meant for projects that are more complex or ambiguous. Here the user hands a brief to Mira, which is Fiverr's AI headhunter, and Mira matches the user with suitable freelancers or teams. One condition applies to this route: submitting a brief through Mira may require signing in to a Fiverr account.

Both routes stop at the same boundary. Fiverr's MCP does not take payments or run checkout. All payments and project checkout happen on fiverr.com, so a user who has found the right person or team in the conversation goes to that website to pay.